# Code review: a date/time tool function for a Claude API application

A developer submitted this Python draft of a tool function, meaning a function that Claude can call when it needs additional data to help a user:

```python
from datetime import datetime

def run(x="%Y-%m-%d %H:%M:%S"):
    return datetime.now().strftime(x)
```

The review measures the draft against the three best practices for tool functions: use descriptive names, validate inputs, and provide meaningful error messages.

**Naming.** Neither `run` nor `x` indicates a purpose. The guideline covers the function name and the parameter names alike, so both have to change. `get_current_datetime` states what the function does, and `date_format` states what the argument controls.

**Validation.** The draft accepts whatever it receives. A tool function should check that required parameters aren't empty or invalid, and raise an error when they are.

**Error messages.** Because the draft raises no error of its own for an empty format, it gives Claude no explanation of what was wrong with the call.

The revised version addresses all three comments:

```python
from datetime import datetime

def get_current_datetime(date_format="%Y-%m-%d %H:%M:%S"):
    if not date_format:
        raise ValueError("date_format cannot be empty")
    return datetime.now().strftime(date_format)
```

The function still gets the current time from Python's `datetime` module and formats it with the supplied string. The new `if not date_format` check ensures that Claude can't pass an empty string as the format. An empty format is an unlikely mistake for this particular function. The check is included because it demonstrates the pattern of validating an input and raising a helpful message that Claude can learn from.